**Hey, I'd like to keep the original dataset row number and a difficulty rating on each hillclimb case. Is there a spot for custom data like that?**

Use `meta`. In the hillclimb state schema (v2), an `Example` row in `state.json` can carry `meta` as arbitrary sidecar data, typed `{ [k]: any }`. It is one of four optional fields beside the required `id`, `prompt` and `results`. The others are `split` (`"train"`, `"val"` or `"test"`), `tags` (an array of strings) and `attachments` (an array of `Attachment` objects).

```json
{
  "id": "geo-204",
  "prompt": "Which river flows through Vienna?",
  "split": "train",
  "tags": ["geography"],
  "meta": { "row": 204, "difficulty": 2 },
  "results": { "baseline": [] }
}
```

The keys inside `meta` are yours to choose, and any of the four optional fields can be left out.